A courtroom-drama improv bot on Claude Fable 5.2 keeps a debug panel showing who handed off to whom. The panel scans the response content for handoff markers, and on some turns it stays empty even though the backup model wrote the reply.

With refusal fallbacks (the beta `fallbacks` parameter plus `anthropic-beta: server-side-fallback-2026-07-01`), each `fallback` content block stands for one model that ran and declined during this turn. `from.model` is the model that declined and `to.model` is the one that continued:

```bash
echo "$response" | jq -r '.content[] | select(.type == "fallback") | "\(.from.model) declined; \(.to.model) continued"'
```

Sticky turns carry no such block, which explains the gaps. The blocks show switch points only. To detect that a fallback model served a turn, look for `fallback_message` entries in `usage.iterations`, and check `stop_reason` too, because the fallback can refuse.